**Knowledge graph: when it fits**

A knowledge graph stores entities as nodes and typed relations as edges. The Claude Cookbook guide "Knowledge graph construction with Claude" recommends one when a question spans many unstructured documents and no single document contains the answer. RAG retrieval will not chain the scattered facts together in that case. Once the facts sit in a graph, multi-hop reasoning, meaning reasoning that follows several links in sequence, becomes traversal along edges. A typical question of this kind is "which vendors are connected to this incident".